When an employee tries to reach a Model Context Protocol (MCP) server without authorization, the result can be an appropriate error and no token at all for the MCP client. That outcome follows from the order of operations: the organization's identity provider checks group membership, role assignments and conditional access rules first, and issues tokens only afterward. This policy enforcement is part of MCP's Enterprise-Managed Authorization extension.